**Gainsight (Customer Communities): An Overview of the Claude Plugin**

Gainsight (Customer Communities) is a plugin listed in the Claude marketplace on claude.com. Its listing carries the tagline "Ask your AI for the community insights you need" and identifies the plugin as the Gainsight Community MCP, a connection between a Gainsight Customer Community and Claude. With that link in place, a user asks for insights about the community in natural language.

The listing names its intended audience directly. It calls the Gainsight Community MCP "Purpose-built for community managers who'd rather ask their AI than navigate multiple dashboards." The contrast it draws is between two ways of getting an answer about a community: moving through several dashboards, or putting the question to Claude in ordinary words.

Three kinds of natural-language work are described in the listing. A user can surface questions that have gone unanswered, identify gaps in the community's content, and pull trends in engagement. All three draw on the user's own Customer Community.

The plugin lists 13 tools. Their names fall into three groups according to prefix:

| Prefix | Number of tools |
|---|---|
| `admin_` | 4 |
| `analytics_` | 6 |
| `search_` | 3 |

The `analytics_` group is the largest, holding six of the 13 tools, and it is twice the size of the `search_` group. The remaining four tools carry the `admin_` prefix.